# Decision Guide: Local or Remote MCP Server for Claude?

Model Context Protocol (MCP) servers give an AI application such as Claude access to tools, prompts and resources that it can use to do work for the user. Local and remote servers function similarly in this respect. They differ in location: a local server lives on the user's machine, while a remote server is hosted on the internet.

**The deciding factor is accessibility.** A local server has to be installed and configured on every device where it will be used. A remote server skips that per-device work, because any MCP client with an internet connection can reach it. This is the key advantage of the remote model.

**A remote server is ideal when one of these applies:**

| Situation | Example question to ask |
|---|---|
| The AI application is web-based | Will people use it in a browser? |
| Ease of use is a priority for the integration | Should users avoid setting up software on each device? |
| The service needs server-side processing or authentication | Does the work or the sign-in have to happen on a server? |

**A local server is the other path** when the goal is direct system access, which Claude Desktop gets by connecting to local MCP servers.

**After choosing remote, decide where the server comes from.** Claude reaches remote MCP servers through Custom Connectors, the feature that bridges Claude and the server. If a third-party developer already offers a remote server for the service in question, add it as a Custom Connector, provided the source is trusted and the server's authenticity has been checked. Otherwise, build a remote MCP server of your own, which lets you connect Claude with any tool.